`oauth-sample-app` is Zoom's official Node.js OAuth sample, listed with the Zoom REST API samples. Beside it is `user-level-oauth-starter`, a starter for user-level OAuth. The same group contains the `api` repository at github.com/zoom/api, which holds API v2 documentation. The Zoom plugin in Anthropic's knowledge-work-plugins repository records 91, 27 and 44 stars for these three repositories respectively.